**Q: I'm practicing Agent Battle at home and `EVENT_URL` in `.env.event` is blank. I assume setup is broken until a host gives me a value?**

It isn't broken. With an empty `EVENT_URL` in `.env.event`, the Agent Battle setup in anthropics/cwc-workshops runs in SOLO mode, meaning a local event server plus one quick-tunnel. That mode is the correct one for at-home practice.

More generally, `EVENT_URL`, `LEADERBOARD_KEY` and `MC_SEED` all come from the `.env.event` file in the `agent-battle` directory, and `setup.sh` reads that file automatically. For this reason the `/cwc-setup` Claude Code command tells Claude not to block on those three values. The variables that do hold up setup when missing are `PARTICIPANT` and `MINECRAFT_EULA`.